Finding out which users hold a given skill or belong to an inbox in Zoom Contact Center is treated as reading user details. The same goes for getting one user's profile, listing users' profiles, listing a user's devices or queues, and listing user templates. In the Zoom plugin's `classic-scopes.md` reference, part of anthropics/knowledge-work-plugins, these seven APIs are associated with the classic Zoom OAuth scope `contact_center_user:read:admin`.